**Runbook: issuing a fresh server certificate for a Claude Enterprise MCP tunnel**

Use these steps when your team issues the server certificate for an MCP tunnel in Claude Enterprise, for example because the current one is close to expiring or a route was added. If you don't issue the server certificate yourself, the server certificate requirements don't apply to you.

1. **Pick the signer.** The certificate authority (CA) that signs must be active on the tunnel: added, not revoked, and not expired. It signs the server certificate directly, with no other CA in between.
2. **Generate the key.** Choose RSA with at least 2,048 bits, or ECDSA on a named curve, which can be P-256, P-384, or P-521. Leave the passphrase off.
3. **Set the names.** In the Subject Alternative Name, put either one DNS name per route hostname or the wildcard `*.<your-tunnel-domain>`. The wildcard covers all routes. With individual names, compare the list with the routes, since each route's hostname needs an entry, including the newly added one.
4. **Confirm the dates.** The certificate has to be within its validity period.
5. **Save the two files.** They are `tls.crt` and `tls.key`, and each is PEM-encoded.
6. **Check the result.** Don't skip this step on the grounds that the CA was accepted earlier. A CA can upload successfully without meeting every requirement for your own certificates, so any server certificate issued from it needs checking too.